To check with pip whether the package is installed, use the hyphenated name, as in `pip show claude-agent-sdk`. To import it inside a Python program, switch to underscores and import from `claude_agent_sdk`. Both spellings refer to one thing, the Python Claude Agent SDK: hyphens mark the pip package name and underscores mark the importable module. Each form is shown in the troubleshooting advice of the Agent SDK Development Plugin README in the anthropics/claude-plugins-official repository.